Better quality control and review at each stage is the stated benefit of building an equity research initiation report one task at a time. A user who explicitly asks for all five tasks together receives a scripted answer with this reason, along with word that a seamless end-to-end workflow is being worked on but that each task must be completed separately for now. The script is part of initiating-coverage, a skill in the anthropics/financial-services GitHub repository.